**Per-user token usage for an RBAC group**

When a Claude Enterprise organization filters token usage by RBAC group, membership is judged on the UTC day the usage happened. Belonging to any one of the named groups on that day is enough for a row to be included, while usage with no group attribution is always left out. Groups can be given in two forms: the tagged ID that begins with `rbac_group_`, or the bare UUID. On the legacy Claude API endpoint `GET /v1/organizations/analytics/user_usage_report`, this filter is `rbac_group_ids[]`.